A provisioning script for a trivia-night hosting app throws away what its first two calls return, and its author is stuck on the third: nothing ties "tokens from GitHub" to "the machine identity our job runs as".

That tie is the federation rule of the Admin API's workload identity federation. A rule refers to two objects made earlier, so the Python script has to keep them. The service account, the machine identity, comes from:

```python
sa = client.beta.organization.service_accounts.create(name="inference-worker", organization_role="developer")
```

The issuer, which describes who signs the tokens, is the object returned by `client.beta.organization.federation.issuers.create`. With it stored as `issuer`, the call to `client.beta.organization.federation.rules.create` names both:

```python
issuer_id=issuer.id,
target={"type": "service_account", "service_account_id": sa.id},
```

Each of these service account and federation calls rejects API keys and needs an `org:admin` OAuth token, which the SDK reads from `ANTHROPIC_AUTH_TOKEN`.